**Client-side tool search with embeddings, Python SDK. Any special header needed?**

Yes, a beta header. The conversation loop in the Claude Cookbook recipe "Tool search with embeddings" (November 24, 2025) sends `anthropic-beta: advanced-tool-use-2025-11-20` on each request. The recipe flags it as important because it enables tool definitions in tool results, and a tool result is how the application hands discovered tools back after Claude calls the `tool_search` meta-tool. With the Anthropic Python SDK, you pass it to `messages.create` through `extra_headers`:

```python
response = claude_client.messages.create(
    model="claude-sonnet-5-5",
    max_tokens=1024,
    tools=TOOL_LIBRARY + [TOOL_SEARCH_DEFINITION],
    messages=messages,
    extra_headers={"anthropic-beta": "advanced-tool-use-2025-11-20"},
)
```

Here `claude_client` is `anthropic.Anthropic()`, `TOOL_LIBRARY` is the list of your tool definitions, and `TOOL_SEARCH_DEFINITION` defines `tool_search`.